**Design note: a tool-calling inventory agent on Claude Models on Google Cloud (Google managed)**

*Goal.* The agent looks up stock, then decides its next call from the result. That pattern benefits from interleaved thinking, in which Claude reasons after a tool returns and before it acts again.

*API.* We build on the Messages API. On the Google-managed platform it is the only API listed for interleaved thinking, and Managed Agents has no entry. Both Microsoft Foundry options, hosted on Anthropic and hosted on Azure, are listed the same way.

*Candidate models.* Seventeen models have the feature as Available here, and the identical set applies on Microsoft Foundry (hosted on Anthropic): Claude Haiku 5.5; Claude Sonnet 4.6, 5, 5.5 and 5.6; Claude Opus 4.6, 4.7, 4.8, 5, 5.5 and 5.6; Claude Mythos 5, 5.1 and 5.2; and Claude Fable 5, 5.1 and 5.2.

*Choice.* We select Claude Sonnet 5.5. On this platform it has interleaved thinking on by default in the Messages API, as part of adaptive thinking.

*Alternatives set aside.* Claude Opus 4.5 and Claude Haiku 4.5 are supported on this platform only in beta. Either would require the beta plus the deprecated extended thinking.

*Data handling, for reference.* Interleaved thinking is HIPAA eligible. It is also eligible for zero data retention, although Covered Models are subject to restrictions. The endpoint to which both eligibility statuses apply is `/v1/messages`.